**What should I check before approving sandbox file copying on our cluster?**

*I'm the Kubernetes admin. The app team wants agents on our self-hosted Claude Managed Agents deployment to receive and return files. What changes in the pods, and what can break?*

Every sandbox pod gains an extra container that copies files in and out. It adds 0.5 CPU and 128 MiB of memory to the pod's limits, so plan capacity for that.

The main risk is old images. Before copying is turned on, every sandbox image has to be built with the scripts and `ant` version in your release's archive, and that includes images your team made itself. With an earlier image, new sandbox pods can't run any session. The feature belongs to the Files API, which is in preview on self-hosted servers.